Dana operates a hosted MCP server and is upgrading it, but several customers still run clients that were built before the new HTTP headers existed. She needs to know whom to turn away.

SEP-2243, an MCP proposal for the Streamable HTTP transport (created 2026-02-04, now Final), ties the answer to the negotiated protocol version. A server implementing the new version MUST reject requests that are missing the required standard headers: `Mcp-Method`, and `Mcp-Name` for `tools/call`, `resources/read` and `prompts/get`. For a missing `Mcp-Method`, the SEP's conformance tests expect status 400 and error code `-32001`.

The server MAY support older clients by accepting requests without the headers when an older protocol version is negotiated. That allowance is optional, so Dana decides whether to offer it. The SEP is a historical record, and the current MCP specification governs.